A platform engineer, Dele, deploys the same JavaScript service to staging and production, each with its own Google Cloud project. He has been editing the region and project name in the code before every release and wants those values to come from the deployment environment.

The Anthropic SDK for Google Vertex (`@anthropic-ai/vertex-sdk`), the TypeScript/JavaScript library for calling Claude through Google Vertex AI, can do this when its client is created with no arguments:

```js
import { AnthropicVertex } from '@anthropic-ai/vertex-sdk';

const client = new AnthropicVertex();
```

Built this way, the client reads two environment variables, `CLOUD_ML_REGION` and `ANTHROPIC_VERTEX_PROJECT_ID`. In addition, it goes through the standard flow of `google-auth-library`, the Google authentication package. Dele sets the two variables in each deployment and ships identical code to both.